**I'm keen to start. Should I just paste my project into Claude and figure out the ground rules as I go?**

The Claude Academy course AI Fluency for Scientists (beta) recommends planning first. Its "Lay the groundwork" section advises that, before you give an AI your work, you develop a plan covering two things: how you will collaborate with the AI, and what data you feel comfortable sharing with it. By the end of that part of the course, you have an understanding of different approaches for collaborating with AI and a set of rules for what you want to share. Settle those questions, then bring in your project.